A helper function in a car dealership's inventory-description tool formats money with two decimal places. When the developer reuses it to cap an agent job at twenty-five dollars, it produces `"25.00"` and the request fails with a 400 error.

Session budgets in Claude Managed Agents (beta) expect `max_list_cost.amount` as a whole number of US cents, written as a string with no leading zeros. The request is rejected with a 400 error when the amount isn't whole cents, when it is zero or negative, or when `currency` is anything other than `USD`.

Twenty-five dollars is `"2500"`, as in this Python call:

```python
session = client.beta.sessions.create(
    agent=agent.id,
    environment_id=environment.id,
    budget={
        "type": "limit",
        "max_list_cost": {"amount": "2500", "currency": "USD"},
    },
)
```

Simply trimming the decimals to `"25"` would set a cap of 25 cents. A `"0"` used to mean "unlimited" fails too; the `budget` field is optional and can be omitted.